A hotel concierge app has a house rule that every stored conversation opens with a message from the guest. After having Claude condense a long stay's chat, the developer keeps the guest's original greeting on top, adds the summary below it, and gets a 400.

The summary came from on-demand compaction (beta header `compact-2026-09-04`), which returns a signed `compaction` block that replaces the messages it covers. The greeting was one of those messages, and any summarized message in front of the block triggers `compaction_block_misplaced`.

The block has to lead `messages`, and the Claude API accepts two layouts. It can be an `assistant` message containing just the block. It can also be the first content block of the first message, whether that message has the `user` or the `assistant` role. The concierge app can keep its rule by dropping the greeting and starting the guest's next `user` message with the block.